**Q: A webinar is basically a meeting, so my Zoom App will see the same host, co-host and attendee roles there, right?**

The roles differ. Webinars have their own running context (client surface), `inWebinar`, which is similar to `inMeeting` but initially available only to the host and panelists. According to the Zoom Apps SDK reference in the partner-built Zoom plugin (Anthropic's knowledge-work-plugins repository), `getUserContext()` returns a role of `'host'`, `'panelist'` or `'attendee'` in a webinar, whereas a meeting uses `'host'`, `'coHost'` or `'attendee'`.

The plugin's example branches on the attendee role to give attendees limited functionality, with `configResponse` being the result of `zoomSdk.config()`:

```javascript
if (configResponse.runningContext === 'inWebinar') {
  const user = await zoomSdk.getUserContext();
  if (user.role === 'attendee') {
    // Limited functionality for attendees
  }
}
```